**Q: Found this in a repo's Claude Code settings.json. What does it do?**

```json
{
  "skillOverrides": {
    "legacy-context": "name-only",
    "deploy": "off"
  }
}
```

It changes the visibility of two skills without touching their `SKILL.md` files. `skillOverrides` maps skill names to values that Claude Code applies to the skill list Claude sees and to `/` autocomplete. The `"name-only"` value means that `legacy-context` is listed to Claude by name, with its description left out. The `"off"` value hides `deploy` from Claude and also from `/` autocomplete. Neither entry would apply to a skill from a plugin installed from a marketplace, since those are managed through `/plugin`.